Can a second API key start a Claude Managed Agents (beta) session with credentials that were stored through a different key? Yes, provided the second key has access to the workspace: any such key can reference them at session creation. Deleting the credential, or the vault that contains it, is how access gets revoked. This follows from vaults and credentials being workspace-scoped.